A freelance developer named Tomás has inherited a half-finished phone system from a hotel booking client. Part of it decides how incoming calls move from step to step, part runs on a server, part runs in a web page, and something in it is broken. Before he picks a plugin for Claude, he wants to know whether a single one spans all of those pieces.

The project is built on SignalWire, so he checks the SignalWire plugin in the Claude marketplace, which is for building voice, messaging, video, and AI agent applications on that platform. Its listing names five areas of coverage: SWML call flows, REST APIs, the Server and Browser SDKs, SWAIG functions, and debugging. Tomás can match his call steps to SWML call flows, his server and web code to the two SDKs, and his fault to debugging. The listing is at claude.com/marketplace/plugins/signalwire.